In its gotchas file, the grant-rfp-writer skill from Anthropic's small-business plugin describes a grant or RFP (request for proposals) submission as a binding commitment with certifications attached. Submitting obligates the organization to delivery, pricing and reporting, and nothing can be edited after the portal closes. The skill therefore treats submitting without explicit approval as a failure mode, and its bad example is uploading a completed package simply because the deadline is close.